**The `model` value in a `fallback_message` entry**

The `model` in a `fallback_message` entry (found in `usage.iterations`) names the fallback model that wrote a response. On a Claude API message thread (beta), use it as the `model` of a new create request, leave out `fallbacks`, and the API stores the thread right away. That thread remains on the fallback model. Choose parameters this model accepts: the fallback attempt might have used settings other than yours, so values carried over from your first request might be rejected.